Stuck items pile up in the task list of a film post-production house's tidy-up service, which re-queues anything that fails. Two statuses from Claude Platform's Compliance API account for the pile, and they need opposite treatment.

**404 Not Found.** If the message names a resource, that resource was usually deleted or never existed. Remove it from the queue rather than trying again. "Usually" matters: some 404s mean something else, so read the message before dropping an item.

**409 Conflict.** The request clashes with the resource's current state. Resending unchanged is not the answer. Resolve the conflict first, for example by detaching child resources, and retry only afterward.

In the service, a 404 that names the resource normally closes the task, while a 409 parks it behind a preparatory step and returns it to the queue once that step is done.